RegulatoryCore is the Amass Connector's collection of regulatory approvals, one of the six Cores it makes available to Claude. Its listing puts the collection at 7K+ FDA and EMA approvals. Behind those approvals sit 466K+ parsed document sections, which the listing says come from labels, SmPCs, EPARs, review documents and regulatory history.